**Q: I run Claude Code with an API key. It'll cut me off when I hit my limit, right? I assumed there's a cap like on company plans.**

That assumption is wrong for API keys. Using Claude Code with an API key from Console, Bedrock, Vertex, or Microsoft Foundry is pay-as-you-go: usage is billed per token to that cloud or Console account. There is no hard stop, and the account is charged for whatever it uses. The "limit reached, resets at *time*" message belongs to Claude Enterprise seats, which draw on a usage pool included in the organization's plan. To watch your spending with an API key, run `/cost` to see the running total for the current session.